A math department head reads a teacher guide and notices that the wrong-answer rows never say where each misconception came from. She asks whether a column went missing.

Nothing is missing. The `k12-check-for-understanding` skill in Anthropic's anthropics/k12-teacher-skills repository bars provenance talk from both its student and teacher files. There is no `KG` or `Training` badge on a row for a distractor (a wrong answer choice), no Source column, no badge in the meta block or on a callout, and no note that a lookup returned nothing. Retrieved data still shapes every row, but the file does not narrate it.

The skill treats an empty progression result as a fact about the retrieval, not about the mathematics. In that case the teacher guide states the prerequisite and next-step routing it does have and says nothing about the rest.